While preparing a vendor comparison for a business-dashboard product, an analyst pastes Anthropic's chart-reading scores into the same spreadsheet column as numbers from a public ranking and a model system card.

Those columns do not line up. Anthropic's cost-optimization runs of Chartography, Surge AI's 100-question set, used tools on Claude Managed Agents and had Claude Sonnet 4.6 as grader in place of the reference judge. The scores are comparable only among Anthropic's own configurations in those runs. They cannot be set against the published leaderboard, or against the Chartography results in the Claude Opus 5.5 system card, which use another grader and `max` effort. Repeat runs also differed by up to 10 points. The analyst should keep the three sets of scores apart and treat small gaps, such as 65.0 versus 67.5, as within noise.